An IT manager has to push an updated install file for Claude in Office, and the Admin Center keeps holding the old one in its cache. Issuing a new identifier would get around that, but she fears that users will lose their conversations.

They will not, provided the origin (the `scheme://host:port` the add-in loads from) and the browser profile holding the data stay the same. The `claude-for-msft-365-install` plugin's documentation lists changes that leave Claude Office add-in history in place, with nothing to do:

- replacing the manifest, the file that points Office at the add-in's URL
- deleting the manifest, or uninstalling and reinstalling
- moving between a sideloaded manifest and the store listing
- a version bump, or a fresh `<Id>` to dodge the Admin Center cache

Storage follows the origin, and the manifest's ID plays no part in the lookup.